**ngrok plugin: plan and usage information**

Besides routing and securing traffic, the ngrok plugin can report on a user's account. Its listing in the Claude marketplace on claude.com states: "It can also tell you what your plan includes and what you're using." That covers two kinds of information, namely the contents of the user's plan and the user's current usage.